Counting the r's in "strawberry" is easy for a person who sees every letter, yet most large language models once got it wrong. The reason lies in what the model receives. Input does not arrive letter by letter. It arrives as numbers that each represent a whole chunk of text, such as a word or subword. This conversion, which also applies to text sent to Claude, is called tokenization.